**Checklist for unattended runs on the Claude Agent SDK for TypeScript**

A job that runs with nobody watching needs to make its waits visible and its limits predictable. Check these points against the SDK version in use.

- **Usage-limit waits.** Unattended retry is controlled by `CLAUDE_CODE_RETRY_WATCHDOG`. Version 0.3.280 improved it so that a usage-limit wait emits a `rate_limit_event` (`rejected`, `resetsAt`) at the moment the wait begins. The `api_retry` heartbeats keep coming while sub-agent work waits.
- **Scheduled fires.** That release added an optional `fireReason` to the task-notification `SDKMessageOrigin`. A local host can declare a scheduled-task fire, but it is honored only in a process that the host started with `CLAUDE_CODE_HOST_SCHEDULED_RUN=1`.
- **Questions with nobody to answer them.** Set `CLAUDE_CODE_EMIT_SESSION_STATE_EVENTS=1` to receive `session_state_changed` events. From 0.3.280 they report `requires_action` while an MCP elicitation (a server's question to the user) is waiting, just as for a permission prompt. In headless sessions, a pending form question is cancelled when the tool call behind it ends.
- **Machine-generated prompts.** Text that happens to contain `@path` or a slash command can be sent literally with the `verbatimPrompts` option, added in 0.3.280. It skips `@path` expansion and slash-command dispatch and, on current CLIs, sends no ambient attachments with the prompt (Claude Code 2.1.248+).
- **Background commands.** Version 0.3.285 made the Bash and PowerShell `timeout` apply to `run_in_background` commands, where it had been ignored. The default is 30 minutes and the ceiling is 2 hours, and the `stopped` task notification explains a stop at that limit.